A medical chronology, as Anthropic's Eve Legal case study describes it, includes the ledger of a client's injuries, the treatment timeline, what it cost, and what came after. Personal injury attorneys build one from the case file, which arrives as anywhere from 2,000 to 100,000 pages of unstructured records. Previously, according to the case study, a paralegal analyzed those records line by line to produce the chronology. Eve Legal is an AI-native platform for plaintiff-side law firms.